# Worked example: triaging five logged Claude Messages API responses

A developer logs whole response objects from `claude-opus-5-6` and reviews five of them. Each Messages API response has the fields `id`, `type` (always `"message"` here), `role` (`"assistant"`), `content`, `stop_reason`, `stop_sequence`, `stop_details`, and `usage`, which holds `input_tokens` and `output_tokens`. The `stop_reason` value explains why generation ended. None of these requests enabled Resumable Messages (beta), so the standard handling applies.

**Response A** shows `"stop_reason": "end_turn"`, `"stop_sequence": null` and `"stop_details": null`. This is the baseline case, in which neither companion field has anything to report.

**Response B** came from this Python SDK call:

```python
response = client.messages.create(
    model="claude-opus-5-6",
    max_tokens=1024,
    stop_sequences=["END", "STOP"],
    messages=[{"role": "user", "content": "Generate text until you say END"}],
)
```

Its `stop_reason` is `stop_sequence`, so Claude emitted one of the two custom strings. The developer reads the response's `stop_sequence` field to learn whether `END` or `STOP` fired.

**Response C** has `refusal`, meaning that Claude declined to respond. The field to read this time is `stop_details`, and the next step is to retry the request on a fallback model.

**Response D** has `model_context_window_exceeded`. The response filled the model's context window, so the developer marks the output as truncated.

**Response E** has `tool_use`, which signals that Claude is calling a tool. The application must run the tool and send back the result. The log also shows a server tool call with no result block, and the developer expects that call to complete in a later response.